When a long-running Claude agent nears its context window limit, it can carry on from a condensed account of the work so far. Building this by hand means turning the message history into plain text, sending that text to the model with a request for a summary, and replacing every earlier message with a new list whose only content is the summary. This render, summarize and replace sequence is a minimal form of compaction. It costs an extra inference call, and overly aggressive summarizing can lose context whose importance shows up later. The Claude API also has a tested first-party version, the `compact_20260112` context edit, used with the beta `compact-2026-01-12`.